**What decides whether a local session is visible**

When a Claude Enterprise user works in a client such as Claude Code on their machine, the Compliance API captures the session as a sequence of inference calls to the Claude API. Every captured call ages under the retention period on its own, and retention determines whether the session can be seen. No lifecycle state is tracked for it on the server. For that reason the local session object offers a timestamp, `updated_at`, but has no field named `status`.